A high school chemistry teacher wants to reuse material from last term. He remembers a long conversation with Claude about a lab unit, and he remembers an artifact that came out of related work. He would rather not look for the two in different spots.

Claude has a sidebar feature for this, called Your library. It keeps chats and artifacts together, so a user can get back to older chats and to their artifacts from one place. The Claude changelog announced it on December 14, 2026, when it took the place of the sidebar's Artifacts row.

The teacher uses Claude Desktop on the Free plan, which is a supported combination: Your library is available on the Free, Pro, Max, and Ultra plans on the web and Claude Desktop. He opens Your library in the sidebar and looks there for both the old conversation and the artifact.